A platform engineer, Sunita, packages Claude Code into small Alpine Linux containers. She has a note to install ripgrep, the search tool, and wants to know where that note came from and how to control which ripgrep gets used.

The note traces back to Claude Code version 1.0.73, which added Linux support for Alpine and musl-based distributions. That release stated that those distributions required a separate ripgrep installation. A later release changed the default: from version 1.0.84, Claude Code uses its built-in ripgrep by default. A user who does not want that behavior can opt out by setting an environment variable:

```bash
USE_BUILTIN_RIPGREP=0
```

So the separate-installation requirement in Sunita's note dates from 1.0.73, and the variable above is how she turns off the built-in ripgrep on 1.0.84 or later.